While writing design notes for a board game recommendation site, a developer describes a flow where Claude scripts lookups against a ratings tool. A teammate has penciled in "nothing is kept after the request" and asks whether that line is accurate.

It is not. The flow uses programmatic tool calling, the Claude Platform feature that lets Claude call a developer's tools from code instead of returning to the model for each call. The feature is built on code execution containers, and data is retained for up to 30 days. For that reason it is not eligible for zero data retention (ZDR).

The corrected note should say that requests combining the code execution tool (version `code_execution_20260120` or later) with tools marked `allowed_callers: ["code_execution_20260120"]` fall outside ZDR eligibility and carry retention of up to 30 days.